**My `SubagentStart` hook never fires when Claude Code's `web-fetch` agent runs. It's defined in my own settings file. Bug?**

That's expected behavior. For `web-fetch`, the built-in subagent that reads web pages for Claude, Claude Code runs `SubagentStart` and `SubagentStop` hooks only if they're defined in managed settings. Ones that live in any other settings file are skipped for this subagent.

Since your hook sits outside managed settings, rewrite it as a `PreToolUse` or `PostToolUse` hook with `WebFetch` as its matcher. Those hooks do run for the pages the subagent fetches.